The Apache License, Version 2.0 is the license of the Anthropic SDK for Java, the library that provides access to the Claude API from Java applications. The project changed to it from the MIT License, and two exceptions follow from that change. Versions released before the change remain under the MIT License, and so do third-party contributions that were merged before it.